A head of research is scoping a study and sees that the design phase alone would consume weeks of staff time. He wonders whether AI could shorten it, and whether a faster design would be a thinner one.

Prosper Global, a humanitarian organization with programs in 35+ countries, reported on both points in Anthropic's "Claude for Nonprofits" Q&A. Nayid Orozco, who is responsible for its Claude deployment, said a research design that the organization estimated at roughly 280 hours was completed in about 20 hours. The 280 figure is Prosper Global's own estimate, and both numbers are approximate.

On quality, Orozco said, "It is not only the hours saved." According to Orozco, the depth of work expanded significantly, allowing teams to conduct more in-depth analysis and modeling than was previously possible.